The Claude API supports the MCP connector in beta for all models, through the Messages API and through Managed Agents. Claude Models on Google Cloud (Anthropic managed) has identical support. The connector lets Claude reach remote Model Context Protocol (MCP) servers without a separate MCP client. On these two platforms, a Messages API request opts in with one beta header chosen from three:

- `mcp-client-2026-11-21`
- `mcp-client-2026-09-15`
- `mcp-client-2025-11-20`